A design agency's operations manager, Kwame, keeps a spreadsheet of Claude plugin releases. Colleagues are supposed to add a row after each one, and they often forget.

The Compliance API can fill the sheet, since it records every new version of a plugin as an activity:

```
GET /v1/compliance/activities?activity_types[]=claude_plugin_version_created
```

Each activity gives `plugin_id` (the plugin that gained a version), `plugin_version_id` (the new version) and `marketplace_id`. The boolean `is_initial_version` says whether this version also created the plugin, which separates brand-new plugins from updates. The `origin` field says how the version came to exist: `library_publish`, `marketplace_sync`, `unspecified` or `upload`.

Results are paginated. A page can hold fewer than `limit` activities while `has_more` is `true`, so the import keeps paging until `has_more` is `false`.